**Web Expert and Agent Builder compared**

The Nimble plugin for Claude provides two skills that are meant to complement each other. Web Expert retrieves data immediately, and Agent Builder creates structured extraction workflows that run at scale. The table sets out what Nimble's marketplace listing assigns to each.

| | Web Expert | Agent Builder |
|---|---|---|
| Suited to | One-off fetches, real-time lookups and live research | Recurring data needs |
| Main actions | Extracting content from any URL, running web searches, discovering URLs with site mapping, bulk-crawling entire website sections | Creating, refining and publishing reusable extraction agents |
| Output | Structured data tables | Extraction agents, plus batch scripts for large-scale runs |

Each skill has behavior of its own beyond the table. When Web Expert meets a difficult page, it applies render-tier escalation, and this happens automatically. Agent Builder searches the existing agents first. It then supports interactive testing with schema previews, which show the structure of the data an agent extracts. The batch scripts that it can generate are intended for large-scale runs of 50+ items.

The dividing question is whether the need recurs. A single lookup or one round of live research belongs to Web Expert, while data that must be extracted again and again is the case for which Agent Builder produces a reusable agent.